# Design note: what `closed` egress leaves open

Self-hosted Claude Managed Agents on Kubernetes offers three values for `egress.mode`, the setting that limits a sandbox pod's network reach: `closed`, `gateway` and `publicInternet`. The narrowest is `closed`, which allows only your servers and the dispatcher. Data can still get out of it, and three paths deserve attention before agents do real work.

**The server itself.** A `closed` sandbox can reach your server. Code that arrives with its own key or token for that server can store data there.

**Pings.** Under some network plugins, kube-router in k3s being one, pings aren't subject to network policies. On such a cluster, sandbox code can put data in a ping and send it to any address. Choosing a stricter `egress.mode` doesn't help, since the gap exists under every mode. Test it by pinging one sandbox pod from another and looking for `100% packet loss`.

**DNS lookups.** A lookup can carry data outward. If the cluster has a network policy granting cluster DNS to all pods, sandboxes get that access too. In `closed` and `gateway` modes, exclude pods with the label `anthropic.com/role: sandbox` from every policy of that kind.

Sandboxes do run startup checks and refuse to start when they can connect to an address that should be blocked, but those checks can overlook DNS access granted this way. The documentation in the release archive has DNS checks for this purpose. Run them at install time and again each time your policies change.

The pre-work routine for `closed` mode is therefore to confirm that pings are blocked, keep sandboxes off cluster DNS, and review the mode's other limits in the release archive's documentation.